**`budget_reached` with workflow runs open**

`budget_reached` is what a Claude Managed Agents session (beta) reports, with status `idle`, when it reaches its budget. Every open workflow run then pauses; a workflow run is the execution of a program that the agent wrote to run many agents in threads. If a tool call is also waiting, the session reports `requires_action` instead. The pause doesn't cut off requests in flight: each thread completes the model request that it already started. A run can therefore pass the budget by one request for each working thread.